Cloud environments are a feature of the hosted Claude Managed Agents service that a self-hosted Claude Managed Agents server doesn't have. A request to create one on your server returns a `400` error. The replacement has two steps: create an environment of type `self_hosted`, and then deploy workers for it. Workers are the processes that poll an environment for work.